Transcripts from a Claude Managed Agents (beta) session remain until they are deleted, since a session is a stateful resource. For the `/v1/agents`, `/v1/sessions` and `/v1/environments` endpoints, zero data retention eligibility exists only for self-hosted Managed Agents under Legacy ZDR. No Managed Agents sub-feature is HIPAA eligible. These data handling terms cover multiagent orchestration, the feature in which one agent coordinates with others.